**The `agent.spawn` hook and subagent models**

The `agent.spawn` hook of an installed Claude Code mod can set the model for a subagent. When it does, Claude Code uses the hook's model in place of the per-invocation `model` parameter, the value Claude can pass as it starts a subagent. For example, if Claude passes `sonnet` on its Agent tool call and the mod's `agent.spawn` hook sets a different model, the hook's choice is the one Claude Code takes.